To answer "Which stages have a gap of more than an hour on Saturday?", a music festival's scheduling agent fetches the full lineup for every stage. All of those listings land in the conversation, though the answer names only two stages.

Programmatic tool calling on Claude Platform is built for this shape of work. Claude runs the several tool calls from code, and only the filtered result, here the stages with a gap, enters the context. The bulky listings stay out of it.

The feature's documentation reports 24% fewer input tokens on agentic search benchmarks, along with a higher score. That figure describes those benchmarks, so the festival's developer should measure the net effect on real runs, because trimming levers interact with the prompt cache and with one another.